**MCP tunnels setup: where do the generated files go? Running outside Kubernetes.**

They go wherever `--output` points, and outside a Kubernetes pod you must set it. For MCP tunnels on Claude Platform (research preview), both `setup init` and `setup renew-cert` accept this flag in one of two forms: `dir:/path` for a directory, or `k8s-secret:NAME` for a Kubernetes secret.

```bash
docker compose run --rm setup renew-cert --output=dir:/path
```

The default, `k8s-secret:mcp-tunnel`, applies only when the binary detects that it is running in a Kubernetes pod. Helm deployments use a different name, because the chart passes `k8s-secret:<release>`. If you installed with Helm, look for the secret named after your release.